A sampling parameter (`temperature`, `top_p` or `top_k`) earns a place after an upgrade to the `anthropic` Python SDK 1.x only when the code visibly depends on it. A documented determinism requirement counts, and so does an A/B test on temperature. The pinned Claude model must also accept the setting, and the code must send API version `2023-06-01`. For a model that its platform has retired, choosing a replacement comes first, and the replacement determines whether the setting survives.